`tool_use_id` links search results to the search call in a streamed Claude Messages API response. The field appears on the `web_search_tool_result` content block, which is separate from the `server_tool_use` block where the call was made. Its value equals the `id` of that preceding call. The two blocks below, from one `claude-opus-5-6` stream and with the results shortened, share an identifier:

```text
{"type":"server_tool_use","id":"srvtoolu_014hJH82Qum7Td6UV8gDXThB","name":"web_search","input":{}}

{"type":"web_search_tool_result","tool_use_id":"srvtoolu_014hJH82Qum7Td6UV8gDXThB","content":[...]}
```